**Taking back an afternoon's wrong turn**

Aiko, a graduate student writing simulation code, copied her project folder before every risky request so she could recover if the edits went badly.

The `/rewind` command serves that purpose. Claude Code 2.0.0 (September 29, 2025) added it to rewind a conversation and undo code changes. The release included several other things Aiko could use:

- a native VS Code extension
- the `--agents` flag, for adding subagents (helper agents) dynamically
- `/usage`, to see plan limits
- Tab to toggle thinking, a choice that was sticky across sessions
- Ctrl-R to search history

One removal affects her older notes. Version 2.0.0 took out the `claude config` command, so the setup steps she saved from version 1 that call it stopped applying with that release.